**Fact-check: corrections to an internal wiki draft on Claude prompt caching**

A colleague drafted a summary of prompt caching, the Claude feature that reuses a repeated prompt prefix. Four sentences needed fixing.

**Draft:** "All platforms offer caching through both the Messages API and Managed Agents."
**Correction:** Three do: the Claude API, Claude Platform on AWS, and Claude Models on Google Cloud (Anthropic managed). On these, the Messages API entry is Available and the Managed Agents entry is Beta.

**Draft:** "On Amazon Bedrock and Microsoft Foundry, caching is a beta limited to some models."
**Correction:** It is Available for all models through the Messages API. The same holds for Amazon Bedrock (bedrock-runtime) and Claude Models on Google Cloud (Google managed). The Messages API is the only API listed for caching on these four platforms.

**Draft:** "The cache saves a copy of the prompt and the reply."
**Correction:** Under the feature's zero data retention (ZDR) eligible handling, prompts and Claude's outputs are not stored. What exists is KV (key-value) cache representations and cryptographic hashes. They stay in memory for the cache TTL, the entry's lifetime, and are promptly deleted after expiry. The wiki must keep the qualifier that restrictions apply to Covered Models.

**Draft:** "Caching has no HIPAA status."
**Correction:** Its HIPAA status is Eligible, so the feature is eligible for HIPAA readiness. The applicable endpoint for this data handling is `/v1/messages`, and the wiki should name it next to the status.